A calendar that you can't access is one Claude can't search either, since your existing calendar permissions carry over. Data from any Google account besides the one you connected is also out of reach. Within that scope, Claude pulls the least information required for the question you asked. These limits apply to the Google Calendar connector, for which you sign in directly with your Google account.